Several scripts calling the Admin API for the same organization compete for a single allowance of 100 requests per minute, whichever endpoints they use. The exception is invite creation, counted separately at 1,200 requests per hour. When pacing Claude Enterprise user-management jobs, keep both numbers in view, because exceeding either one produces a 429 Too Many Requests response.